**Q: We run a Claude Enterprise MCP tunnel from the Helm chart with its egress policy enabled. Is a route enough for the proxy to reach a server, or does something else need updating?**

A route alone isn't enough while the egress policy is on. Each MCP server also needs an entry in `networkPolicy.egress.mcpServers`, a top-level value in `values.yaml`. A missing server can show up in the proxy's log as `upstream connection failed` or `DNS lookup failed`.

Be careful if that list is currently empty. A default rule allows all pods in the release's namespace, and it ends as soon as the list gets its first entry. When you add one server to an empty list, add your other MCP servers in the same edit, then apply the change.